**Finding a cloud environment depending on screen layout**

The position of the message box on the claude.ai/code new-session screen determines where the environment selector shows your Claude Code cloud environments. If the box sits somewhere other than the middle of the window, look under **Cloud**, selecting **More** when the list is long. If it sits in the middle, open the submenu named **Environments**. In the middle layout, the first menu has a search field at its top, where entering the name brings up **Default**.